Claude Fable 5.2, Fable 5.1 and Fable 5, along with Claude Mythos 5.2 and Mythos 5.1, are listed for thinking titles on Amazon Bedrock's `bedrock-runtime` endpoint. The status is beta on the Messages API, and titles are streamed lines saying what Claude is working on as it thinks. None of these five models carries the endpoint's warning about the `thinking-display-titles-2026-12-01` header being rejected, which concerns Claude 4.6 and earlier models.